Sofia, a research software engineer, copied a working Claude workflow from her lab's `analysis-tools` repository into a new one called `analysis-tools-v2`. She added the same secrets and kept the same permissions, yet the new repository's run fails with an authentication error against Google Cloud.

The next thing to inspect is on the cloud side. Claude Code GitHub Actions with a cloud provider relies on a trust configuration, meaning the setup that tells the cloud to trust the workflow's OpenID Connect (OIDC) token. That configuration has a repository condition, and the condition must match the repository exactly. Sofia compares it character by character with the new repository's name and finds that it still names `analysis-tools`.

This check applies on Google Cloud's Agent Platform, Amazon Bedrock, and Microsoft Foundry alike. The related checks are that the workflow has the `id-token: write` permission and that its secret names match the ones added.